**Interview question: a developer leaves, so what do you check in the Claude Admin API?**

*The prompt.* Using the Python SDK, describe how you would handle a departing developer's membership and API keys in a Claude Console organization.

*A strong answer starts with the keys.* Every key returned by `client.organization.api_keys.list` has a `principal`, the identity that it acts as. The developer's personal keys show `{"type": "user_actor", "user_id": "user_..."}` with the developer's ID. A value of `{"type": "service_account_actor", "service_account_id": "svac_..."}` points to a service account, and `null` points to a workspace key.

*It keeps reach apart from identity.* The `scope` field answers where a key works: `{"type": "workspace", "workspace_id": "wrkspc_..."}` for a single workspace, or `{"type": "organization"}` for a key usable in several. The list can be filtered by `status` and `workspace_id`, but the second filter hides organization-scoped keys, so this search leaves it out.

```python
import anthropic

client = anthropic.Anthropic()

for api_key in client.organization.api_keys.list(limit=10, status="active"):
    print(api_key.id, api_key.principal, api_key.scope)

# Deactivate and rename a matching key in one call
client.organization.api_keys.update(
    "apikey_01Rj2N8SVvo6BePZj99NhmiT", status="inactive", name="New Key Name"
)

removed_user = client.organization.users.remove("user_01WxYzAbCdEfGhJkMnPqRsTu")
print(removed_user.id)
```

*It picks the removal that fits.* `users.remove` takes the person out of the organization and returns `id`. Someone who leaves only one workspace calls for `client.organization.workspaces.members.remove("user_...", workspace_id="wrkspc_...")`, whose result carries `user_id`.

*It names the credential.* Both removal calls send an access token from `ANTHROPIC_AUTH_TOKEN` in a Claude Console organization, and `ANTHROPIC_API_KEY` must be unset for the token to be the credential that goes out.